# Meeting agenda: questions for the account team about Claude Opus 5.6 on Amazon Bedrock

This agenda suits a customer that wants Claude Opus 5.6 on Amazon Bedrock with zero data retention. Each item pairs a question with the rule behind it.

**1. Do we qualify for zero data retention?** Covered Models, a group that includes Claude Opus 5.6, require 30-day data retention unless the customer qualifies. Without confirmation from Anthropic or AWS, the model runs only in a mode that retains prompts and responses, such as `aws_review`.

**2. Does eligibility for Enterprise Frontier Safeguards cover us?** For an eligible customer, its own use of Claude Opus 5.6 can qualify for zero data retention, and no Amazon S3 bucket is required for that.

**3. Is zero data retention actually on for our account?** This question goes to AWS, and it needs an answer before anyone relies on the arrangement.

**4. Does our connected bucket receive this model's data?** Raise this with AWS only if a bucket is already connected. Participants in the Cyber Verification Program should note that the program has requirements of its own.

**5. Can our account use the model in AWS GovCloud (US)?** The AWS account team answers this one. In GovCloud (US), Claude Opus 5.6 comes only with zero data retention and only for customers eligible for Enterprise Frontier Safeguards. Setting up Enterprise Frontier Safeguards is not part of getting that access.

**Until the answers arrive.** Stay on Claude Opus 5.5 while zero data retention is needed and unconfirmed. With retention off and no confirmation, Bedrock rejects Claude Opus 5.6 requests. The instructions on the model's card in AWS's Anthropic model cards turn on 30-day retention, which suits only a customer that can accept it.